# Architecture decision record: self-hosting the simulation agents

**Status:** accepted

**Context.** Two agents on Claude Managed Agents will run an in-house circuit simulator and summarize the results. An environment, which configures the sandbox where tools execute, has the type `cloud` or `self_hosted`. With `self_hosted`, our own worker executes the tools.

**How the need surfaced.** We checked the draft config by reading the job clause by clause. The test asks five things: whether every verb has an enabled tool or MCP server, whether every MCP server and repo mount has its credential, whether every external host is reachable under the networking setting, whether every referenced file, repo or dataset is mounted, and whether "done" can be checked. While working through "run the simulator", we saw that the cloud container would not have that program.

**Decision.** Use `self_hosted`. A job that needs binaries or data missing from the cloud container is one of three signals for it. The other two, tools that must run on our infrastructure and secrets that can't leave it, don't apply to this project. Without any of the three, we would have stayed on `cloud`.

**Consequences.**
- One environment serves both agents, since an environment isn't bound to a single agent. When a third simulation agent arrives, we look at this environment first.
- We run on Claude Platform on AWS, so the worker authenticates through IAM where it would otherwise use an environment key.
- Sessions there can't attach memory stores, so neither agent's design may depend on one.